# Service account membership in Claude Platform workspaces

A service account's place in a workspace is described by its `workspace_role`. That role settles two things: what the service account can do inside the workspace, and which workspace-scoped permissions it can be granted when it authenticates through federation.

The Claude API assigns the role through `POST /v1/organizations/workspaces/{workspace_id}/service_accounts`, the Create Service Account Workspace Member endpoint. Its `workspace_role` body parameter has the type `NoBillingWorkspaceRole`, which allows four values:

- `"workspace_admin"`
- `"workspace_developer"`
- `"workspace_restricted_developer"`
- `"workspace_user"`

Membership can be implicit or explicit. Without anyone calling the endpoint, every service account is already an implicit member of the default workspace, with the role `workspace_user`. Adding the service account to the default workspace explicitly is how an administrator gives it a chosen role there.

Explicit membership can also be changed with the same call. When the service account is already an explicit member of the workspace named in the path, the endpoint replaces its existing `workspace_role` with the one in the request.

Consider one service account over time. At first it holds `workspace_user` in the default workspace, implicitly. An administrator then posts `"workspace_role": "workspace_developer"` for it against the default workspace's ID, and it becomes an explicit member with that role. A later post with `"workspace_role": "workspace_restricted_developer"` overwrites the developer role, so the service account ends up as `workspace_restricted_developer` in that workspace.